**Why Claude Code group settings need re-adding after a directory change**

An Enterprise admin may find that newly synced groups have no Claude Code configuration of their own, even though the earlier groups did. Each configuration must be added again for the new groups on the Managed settings page in claude.ai, since nothing transfers from the previous groups. This is a current limitation of Claude Code server-managed settings, and it arises when an organization replaces its SCIM directory, the source that syncs groups from its identity provider.